On his Windows workstation, Marcus installed Claude Code through npm, found `claude.cmd` in his npm folder, and pointed his Python agent at it. Connecting fails with a `CLIConnectionError` that begins:

```
Refusing to execute batch script 'C:\\Users\\you\\AppData\\Roaming\\npm\\claude.cmd'
```

The Python Claude Agent SDK starts the Claude Code CLI as a subprocess, and on Windows it declines to connect when the CLI path is a `.bat` or `.cmd` batch script. The `claude.cmd` file is a shim, a small wrapper script that the npm install creates, so it falls under the rule. Windows runs such scripts via `cmd.exe`, which can execute commands injected through arguments.

Marcus should point `ClaudeAgentOptions(cli_path=...)` at a native `claude.exe` or remove the option. Versions of `claude-agent-sdk` before 0.2.124 did not perform this check.